A graduate student launched Claude Code with the setting that should let Claude script many tool calls together. He is about to send a big cleanup prompt when he notices this message:

```text
Code Mode (experimental) will be on after you quit and start Claude Code again the same way. This session uses the ordinary tools.
```

The message means that Code Mode, the experimental Claude Code feature in which Claude writes JavaScript that makes several tool calls in one step, is off in the current session. Claude would request Bash, Read and Edit calls directly instead. The fix is a restart: he exits Claude Code and starts it the same way as before, with the variable set to `1`. On macOS, Linux or WSL that is:

```bash
CLAUDE_CODE_EXPERIMENTAL_CODE_MODE=1 claude
```

He then looks for the line beginning `Code Mode (experimental) is on`.